**Do I need `async for` to read Managed Agents session events in Python? I'd like a plain script.**

A plain script works. In the Python SDK for Claude Managed Agents (beta), the session event stream is a context manager that you open with `with` and iterate with an ordinary `for`. A `match` on `event.type` routes each event, and a guard narrows a case further:

```python
with client.beta.sessions.events.stream(session.id) as stream:
    for event in stream:
        match event.type:
            case "agent.custom_tool_use" if event.evaluated_permission == "allow":
                result = call_tool(event.name, event.input)
            case "session.status_terminated":
                break
```

The guarded case matches only custom tool calls that are already allowed. `call_tool()` is your own function that runs the tool and returns text. To start work, send your `user.message` inside the `with` block, before the `for` line.